New administrators at an elevator maintenance firm keep asking what each sign-off choice will do to the tile in the company's ops console. The console's developer decides to add a cheat sheet for controls that a person confirms by hand.

These are manual controls in the Security posture results of the Claude Compliance API, and the sign-off is an attestation. `GET /v1/compliance/organizations/{organization_id}/security_posture` reports them as follows.

| Attestation in effect | `status` | `rating` | `attestation` |
| --- | --- | --- | --- |
| Completed (`completed`) | `attested_completed` | `passed` | Shown |
| Accepted risk (`accepted_risk`) | `attested_accepted_risk` | `passed` | Shown |
| Failed (`control_failed`) | `failed` | `failed` | `null` |
| None | `not_attested` | `not_attested` | See below |
| None, and nobody can attest | `attestation_not_enabled` | `not_attested` | `null` |

A control that was never attested has a `null` `attestation`. A Completed or Accepted risk attestation that is no longer in effect still appears, with a `state` other than `in_force` or `null`.